`/reload-plugins` is a command typed inside a Claude Code session, and it is the step to take for a plugin that is installed, shows no errors, and was installed during the current session but isn't working yet. Its output starts with `Reloaded:` and gives counts of plugins, skills, agents, hooks, and servers. If something failed to load, the output also includes `N errors during load. Run /plugin for details.`

```text
/reload-plugins
```